An IT administrator at a research institute has been asked to keep an inventory of everything a scientific add-on brings into Claude, with each capability recorded under its exact name. The add-on in question comes from a company whose models pair physics-based simulation with machine learning.

That add-on is the SandboxAQ plugin in the Claude marketplace, whose tagline is "Large Quantitative Models for scientific discovery." Its listing names seven tools. One is AQCat. Four share the Aqpotency prefix: AqpotencyPotency, AqpotencyScreen, AqpotencyScan and AqpotencySelectivity. The remaining two concern jobs: Check Job Status and Check Job Results. The administrator can enter these seven names in the inventory as written, keeping the capitalization shown, and note that they come from the SandboxAQ listing at claude.com/marketplace/plugins/sandboxaq.